**We want zero user-installed mods in Claude Code. I gather that means writing a policy mod that refuses them all?**

No code is needed for that. Set the `allowManagedModsOnly` option on the built-in guard, the policy mod that Claude Code loads ahead of users' mods, in managed settings:

```json
{
  "pluginConfigs": {
    "cc-plugin-sec-default@builtin": {
      "options": { "allowManagedModsOnly": true }
    }
  }
}
```

Only your organization's mods and those built into Claude Code then run their hooks. The guard has to load, so if you set `prependPlugins`, include `sec-default@builtin` in it.

A policy mod of your own is for finer jobs: allowing some users' mods while refusing others, or recording what mods do.